**Q: I remember auto mode being the out-of-the-box setting only for Pro, Max, Ultra, and Team subscribers. Still the case?**

That describes versions before Claude Code v2.1.283. From v2.1.283 on, `auto` is the built-in starting permission mode for sessions in a terminal or through the VS Code extension, without that plan condition. On earlier versions, the default is `auto` only on Pro, Max, Ultra, or Team plans in sessions that fetch feature flags, and `default` (Manual) otherwise.

Some cases take priority and start in Manual: a settings file that sets `disableAutoMode` to `"disable"`, `claude -p` and Agent SDK runs, and eligible sessions under an organization's HIPAA configuration on v2.1.285 through v2.1.325. A `--permission-mode` flag or `permissions.defaultMode` setting also outranks the built-in default in a terminal.